**Q: My understanding is that once a Claude Message Batch is submitted, you're stuck waiting it out. Is there really no abort in the Rust SDK?**

There is one. The Anthropic Rust SDK puts a `cancel` method on the same handle that creates, retrieves and reads batches. Get the handle from `client.messages().batches()` and pass it the batch's ID:

```rust
let batches = client.messages().batches();
batches.cancel(&batch.id).await?;
```

The method is async, so await it. It needs the `id` of the batch that `create` returned, which you should store anyway because a batch can take up to 24 hours. In code that reads results, a canceled request is neither `MessageBatchResult::Succeeded` nor `MessageBatchResult::Errored`. Handle it in a catch-all match arm, where `other.kind()` gives its kind.